Configuring Claude Code for a small agency, Mei wants to stop subagents that request the Opus tier and subagents that request a git worktree. Her first draft squeezed both conditions inside one pair of parentheses.

A `Tool(param:value)` rule, which denies or prompts for a tool call based on an input parameter, names exactly one parameter. Gating on both `model` and `isolation` takes two rules:

```json
{
  "permissions": {
    "deny": ["Agent(model:opus)", "Agent(isolation:worktree)"]
  }
}
```

Two more limits apply to whatever she writes next. The parameter must be a direct field of the tool's input, as `model` is on the Agent tool, so a field nested inside an object or array can't be named. On a built-in tool, the parameter can be matched only when its value is a string, number, or Boolean.